`jamescalam/ai-arxiv2-chunks` is the prechunked form of v2 of the AI ArXiv dataset, hosted on Hugging Face Datasets; prechunked means the papers' text is already split into pieces. It supplies the knowledge for the agent in "Claude RAG agents with LangChain v1", a Claude Cookbook tutorial dated March 14, 2024, which treats a place to pull knowledge from as the first requirement of a RAG (retrieval-augmented generation) agent. The raw version of the same data is available separately as `jamescalam/ai-arxiv2`.